Anthropic Interviewer is a research survey tool from Anthropic. It is powered by Claude, and its job is to conduct detailed user research interviews. The tool carries out these interviews automatically and at scale, so the interviewing itself is done by the Claude-powered tool. It runs on the Claude Free, Pro and Max plans.